An exported `ANTHROPIC_BASE_URL` has no effect on certain API requests from the latest Claude Platform `ant` CLI. Those requests take their host from `--base-url` when the flag is given, fall back to the `base_url` of the selected profile, and finally go to `https://api.anthropic.com` when that profile defines none. This host selection applies to commands that have no key or token piped to them and that select their profile with `--profile`.